Needing help with API design, data modeling or service boundaries is one way to bring a particular Engineering plugin skill into play. Using certain wording is the other: a request containing "how should we architect", "what's the right architecture for", "design a system for" or "system design for". Both routes lead to `system-design`, the skill for designing systems, services and architectures in the Engineering plugin of Anthropic's anthropics/knowledge-work-plugins repository.